**Q: We just made a fresh Slack channel for our team and I'd love to skip a step. Can I attach a Claude Tag Bundle over the API and have that call set the channel up too?**

No, attaching never sets a channel up. The Attach Bundle endpoint in the Claude platform's beta organization API connects a Claude Tag Bundle to either a Slack channel or a Slack workspace:

```
POST /v1/organizations/claude_tag/bundles/{bundle_id}/targets
```

It requires that the channel or workspace is already set up when you make the call. For your new team channel, that means two steps in order: get the channel set up first, then send the `POST` to attach the Bundle.